Kenji administers laptops for a robotics team. He allowed the company's Git server on port 443, yet only one of the team's two plugin marketplaces refreshes by itself in local Code sessions of Claude Desktop on third-party (3P).

The addresses explain the difference. For automatic plugin updates, Claude Code reaches a Git host on a port that depends on the marketplace's or the plugin's address. An address that starts with `https://` uses HTTPS. An address that starts with `git@` uses SSH, on port 22. Kenji's second marketplace has a `git@` address, so he needs to allow port 22 to that host.

He should check the plugins' addresses too, not just the marketplace's. A plugin listed only by a GitHub `owner/repo` name updates only over SSH, which needs port 22 to `github.com` and a device with SSH set up for GitHub.